**A pasted address that the assistant refuses to open**

A support lead pastes `skill://acme/billing/refunds/SKILL.md` into the company's in-house assistant and asks it to follow those refund steps. The assistant refuses, because its developer, Tomás, only allowed instructions that appeared in the server's catalog at startup.

That restriction breaks a rule of the Model Context Protocol (MCP) Skills Extension, SEP-2640 (created 2026-04-23). A skill is a directory with a `SKILL.md` of workflow instructions, served as MCP resources. Host applications MUST support loading a skill given only its URI. The baseline is that a model holding the URI can read the skill, whether the URI came from the server's instructions, from another skill or from the user.

Tomás should accept the pasted URI, confirm it with `skills/get` (the scheme alone does not prove that a resource is a skill), and read it with `resources/read`. SEP-2640 is Final and historical, so he should check the current specification for later changes.